**Claude Duet permissions (Team plans)**

Claude Duet has two organization-level permissions on Claude Team plans. The first is turning Claude Duet on or off, and the second is deleting the organization's Claude Duet data. Both are held only by Owners and the Primary Owner. Members with the Admin role or the User role can perform neither of these actions.